**When does EFS launch? One date for everyone?**

Anthropic's Enterprise Frontier Safeguards (EFS) doesn't arrive all at once. It rolls out in phases, and those phases begin in Fall 2026.

EFS pairs automated safety monitoring with an option to keep the retained monitoring data in customer-controlled cloud infrastructure. It's intended for organizations whose privacy or regulatory obligations make retention by Anthropic difficult.

Using the models doesn't depend on that schedule. All commercial customers can use Claude Fable 5.2, Fable 5.1, and Fable 5 under the standard policies, which retain prompts and completions for at least 30 days by default. To smooth the move to EFS, eligible customers will also receive a limited-time option to use zero data retention with those three models for their own internal business applications.